Letting Claude Desktop users start sessions again while your bootstrap server (the hosted configuration endpoint) is down means moving its settings into the device profile. Stale inference keys and other outdated values come out; the connection, models, and restrictions go in, written as profile keys like `inferenceProvider`. Groups that receive different settings each need their own profile to retain their connection and restrictions. Retention periods must be excluded, since deleted sessions can't be recovered, and Enterprise Admin Console organizations under HIPAA shouldn't do this at all. After deployment and a restart, the change takes effect through `bootstrapEnabled` set to `false`.